**How to watch a batch job's token use on the day it runs**

A Claude Console organization starts a large job in the morning and wants to follow its token consumption through the afternoon. The right tool is the Admin API's legacy usage report, `GET /v1/organizations/usage_report/messages`. It is still supported, but it is not in the SDKs, so call it with raw HTTP.

1. **Choose a fine bucket.** Set `bucket_width=1h` or `bucket_width=1m`. With `1d`, the report ends at the most recent UTC midnight and shows nothing of today.
2. **Allow for lag.** The report trails by roughly 30 minutes, and a bucket shows up only once it has ended. With hourly buckets, tokens spent at 14:05 cannot appear before the 14:00 bucket closes at 15:00.
3. **Size the page in buckets.** On the legacy reports, `limit` counts buckets. The defaults are 7 for `1d`, 24 for `1h` and 60 for `1m`, and the ceilings are 31, 168 and 1,440. A default `1m` page therefore holds one hour.
4. **Collect every page.** Keep following `next_page` for as long as `has_more` is true.
5. **Pace the loop.** Fetching successive pages can go faster, but a repeating poll should run about once a minute.

Dollars for the same afternoon come from elsewhere. The legacy `GET /v1/organizations/cost_report` is daily and ends at the last UTC midnight, and it omits Priority Tier costs, unlike `usage_report/messages`. The only place to read today's cost is the beta endpoint `GET /v1/organizations/analytics/cost`, and its figures are complete only as far as the `data_refreshed_at` value in the response. A monitor that shows both numbers should label the cost with that timestamp, because the token count will usually be more recent.